Home brewers keep a chat open in a fermentation-log app for the life of a batch of beer. Those chats began on Claude Sonnet 5 and will continue on Claude Sonnet 5.6. To save tokens, the developer planned to forward only the last few messages, using whichever of the company's two accounts was convenient.

Both shortcuts conflict with the Messages API migration steps. When a conversation changes models, the app sends the full history, whatever the starting model. Stored conversations are also replayed through the account that produced them, so each saved chat goes back through its original account.

The account step applies to migrations from Claude Sonnet 5, Claude Sonnet 4.6, Claude Sonnet 4.5, Claude Sonnet 4, and Claude Haiku 4.5. Claude Sonnet 5.5 and Claude Haiku 5.5 are the two starting models without it.